Enterprise Frontier Safeguards (EFS) workspaces on Claude Platform must not receive protected health information (PHI). The rule covers a company's own PHI and also PHI that it sends on behalf of its customers. Two facts lie behind it: EFS is not a HIPAA-eligible service, and the company's Business Associate Agreement (BAA) doesn't cover it.